Science teachers describe an interactive lesson page in a sentence or two, and a classroom tool builds it with Claude Opus 4.8. The developer wants one short block of prompt text that keeps the pages from looking like templates, the generic style that users call "AI slop." This compact snippet is suited to Claude Opus 4.8:

```text
<frontend_aesthetics>
NEVER use generic AI-generated aesthetics like overused font families (Inter, Roboto, Arial, system fonts), cliched color schemes (particularly purple gradients on white or dark backgrounds), predictable layouts and component patterns, and cookie-cutter design that lacks context-specific character. Use unique fonts, cohesive colors and themes, and animations for effects and micro-interactions.
</frontend_aesthetics>
```

A block this brief can work because Claude Opus 4.8 needs less frontend design prompting than previous models. It works well alongside the two techniques for design variety: giving a concrete visual spec, or asking the model to propose several directions so that the teacher chooses one before anything is built.